**Will Claude Code cut off my background process after a while?**

*Q: A coworker told me Claude Code kills background commands after some time limit. I leave a watch build running all afternoon in VS Code, though, and it's never been stopped. Who's right?*

You both are, because the limit applies only to unattended sessions. Background Bash and PowerShell commands are time-limited when Claude Code runs without you working in it: for example a run with the `-p` flag, an Agent SDK application, a CI job, or a cloud session.

A local session that you work in yourself has no time limit on background commands. That covers a terminal, the desktop app, and the VS Code extension, which explains why your watch build keeps going.